**Our company already has a commitment with Anthropic. I heard we can put it toward Tanium Cloud. True?**

True. Tanium Cloud, Tanium's endpoint security and management product, is available to buy through the Claude Marketplace, and its listing states: "If you have an existing Anthropic commitment, you can apply it here." The option depends on the organization already holding such a commitment, which your company does. To begin a purchase, the listing offers a "Request to buy" option, and it invites buyers to contact the team to find the right path for their organization.